`$ACTIONS_ID_TOKEN_REQUEST_URL` is the address a GitHub Actions job calls to obtain the OIDC token with which `ant apply`, the `ant` CLI's Claude API resource command, authenticates through Workload Identity Federation. The job needs the `id-token: write` permission. Append the audience `https://api.anthropic.com`, send `$ACTIONS_ID_TOKEN_REQUEST_TOKEN` as the bearer token, and keep only the response's `.value`:

```bash
curl -fsS -H "Authorization: Bearer $ACTIONS_ID_TOKEN_REQUEST_TOKEN" \
  "$ACTIONS_ID_TOKEN_REQUEST_URL&audience=https://api.anthropic.com" \
  | jq -r .value > "$ANTHROPIC_IDENTITY_TOKEN_FILE"
```

Place this step ahead of the one that applies.